Most Anthropic SDKs fix the position of middleware (request and response interceptors) added for a single request: it goes after whatever the client has registered. One SDK leaves the entire sequence to you for that request, and it is the C# SDK. There, the request gets a complete new handler list, and the list's order is the execution order. A handler placed first in that list runs its "before" code first and its "after" code last, wrapping the handlers that follow.